`k12-lesson-plan-creation`, a lesson-building agent skill in the GitHub repository anthropics/k12-teacher-skills, requires framework names to be spelled out in every teacher-facing document, such as the lesson plan and the observation template. Its example is to write "Science and Engineering Practice" and not a bare "SEP". The stated reason is that a teacher should never need to look up an acronym.